Custom skills, Claude Docs, cloud Cowork tasks, and artifacts that couldn't transfer all end up deleted, per Anthropic's data retention practices, when they remain in a personal Claude account after a move to a Team or Enterprise organization. You can't go back to rescue them, because opening or exporting from the old account is no longer possible once it shuts. That shutdown is the closing of the personal account, which happens as the move completes; Apple App Store subscribers see it happen a few weeks afterward.